**Five misconceptions about offering Enterprise Frontier Safeguards to customers**

Enterprise Frontier Safeguards (EFS) lets a company that serves Claude keep its eligible customers' safety data in a bucket that the company or the customer holds. Several wrong assumptions about it are worth correcting.

**"It is only about storage location."** Choosing who holds safety data is one of three reasons to use it. EFS also fits customers who want models that require 30-day data retention, and customers who want your team or theirs, rather than Anthropic's, to review what safety monitoring finds.

**"It is the same route as EFS for our own staff."** These are separate. For your own team's work, you get EFS for your internal organization.

**"Our zero data retention terms cover it."** A company that accepted only the zero data retention (ZDR) terms, and not the EFS terms, follows the User profiles guide instead of the setup for offering EFS to customers.

**"A BAA lets us use it with health data."** On Claude Platform, accepting the EFS terms grants access only to organizations that don't process protected health information (PHI), with or without a Business Associate Agreement (BAA) with Anthropic. A company with a BAA also can't currently get EFS on Claude Models on Google Cloud (Google managed) or Amazon Bedrock.

**"It covers only some requests in a workspace."** When a workspace has EFS on, EFS applies to every request in it. That workspace's data can optionally be encrypted with a customer-managed key.

Offering EFS to customers is in beta, and it comes under your agreement with Anthropic, for example the Commercial Terms of Service and the Service Specific Terms.